**Q: Where does the text of my prompts and messages actually end up in a Claude Managed Agents session? I'm trying to understand the advice against putting API keys in them.**

Prompts and messages are stored in the session's event history. A client that lists that history gets them back, as in this TypeScript loop:

```ts
for await (const event of client.beta.sessions.events.list(session.id)) {
  handle(event)
}
```

They are also included in compaction summaries, so compaction can't be counted on to drop a key. An API key placed in the system prompt or a user message is therefore durably persisted and readable via the API for the life of the session. Keep keys out of both, and use a vault credential or a custom tool that your own process executes.